A network-only sandbox has to cover indirect routes as well, since a command might get some other program to use the network for it. On macOS, Anthropic Sandbox Runtime (srt) has a mode that restricts the network along with Unix sockets, raw packets, signals, mounts, Mach services, launchd jobs, Launch Services, Apple Events and typing into the terminal, and permits the rest. The mode is `default: "allow"`. Two cases fall outside it: `filesystem.default` set to `"deny"` retains the full sandbox, and the default profile stays in force for any command wrapped with its own filesystem lists or credential env rules.